Rosa is a tenant administrator for Claude for Government at a state transportation agency. Her onboarding notes tell her new deputy, also a tenant administrator, to enter a work email and then pick a sign-in method on a second page. The deputy reports that no such page appears.

The notes are out of date. Claude for Government release 2026.09.22.1 changed web sign-in for tenant administrators and Primary Owners and removed the **Choose sign-in** page. After the change, **Continue** went straight to single sign-on when the tenant had it set up. The **Email me a sign-in link** option moved under the form where the work email is entered.

Rosa's revised notes need two lines: enter the work email and click **Continue** for single sign-on, or use **Email me a sign-in link** under that same form.